**As a fallback when the redirect fails, could users just copy the code from the browser into my app? Lots of older tools did that.**

Not with Sign in with Claude (beta). An app waiting on the result must never let anyone paste in the callback's URL or a code from the callback. If the callback can't reach the device that started the sign-in, as with a chatbot, don't start sign-ins there.

Also, don't start sign-ins on a page that identifies a chatbot's or app's user from something a person can forward, such as a token in the page's URL or a code from the chatbot or app. These rules hold whether the app starts the sign-in itself or opens your own login page.